An instructor at a coding bootcamp is preparing slides for a class project, a chess-club assistant that pulls tournament pairings from a hosted tool server. One slide summarizes each Claude feature that the project touches, and two lines are still blank for the piece that talks to the server: release stage and data retention.

That piece is the MCP connector, which lets the Messages API reach remote Model Context Protocol (MCP) servers with no separate client. Its release stage is beta. On retention, it is not eligible for zero data retention (ZDR); data from this feature is retained according to the standard policy.

The slide can read: "MCP connector. Status: beta. ZDR: not eligible, standard retention policy applies." Students then use it by passing `mcp_servers` and a matching `mcp_toolset` in `tools` on each request.